At two in the morning, on-call engineer Sofia copies her working Datadog log search, points it at spans, and gets a `400` response. The query text looks fine to her.

For a `400`, the Datadog API reference in the `datadog-api` skill of Anthropic's claude-tag-plugins repository says to check whether the request is missing or over-including the JSON:API envelope. That envelope is the `{"data": ...}` wrapper around a payload. The collection endpoints (incidents, users, downtime, notebooks, spans) use it, while v2 logs and events search take a flat `{"filter": ..., "page": ...}` body.

Sofia's request is missing it. `POST /api/v2/spans/events/search` expects this:

```
{"data":{"type":"search_request","attributes":{"filter":{"query","from","to"},"sort","page":{"limit","cursor"}}}}
```

The opposite mistake is sending a wrapped body to the log search endpoint, which over-includes the envelope.